**Policies that restrict but cannot grant**

A policy in the Windows `HKCU` hive is writable by the person, and a remote policy may still be awaiting the server's confirmation in the current session. Where either is the only policy Claude Code has, whatever it holds remains in force, yet it cannot grant plugins the right to override deny rules. Neither counts as composed by an administrator, so the sec-default mod declines to take its `allowModsToOverrideDenyRules` option from them.